A data engineer wants a timestamp recorded when Claude Code's shell calls fail, but not when a file read fails. He knows which event to attach his command to and is unsure what to write as the filter.

In Claude Code hooks, which are shell commands run at lifecycle events, the filter is the `matcher`, and each event type matches on a specific field. For `PreToolUse`, `PostToolUse`, `PostToolUseFailure`, `PermissionRequest` and `PermissionDenied`, that field is the tool name. Example values are `Bash`, `Edit|Write` and `mcp__.*`. His settings entry is:

```json
{
  "hooks": {
    "PostToolUseFailure": [
      {
        "matcher": "Bash",
        "hooks": [
          { "type": "command", "command": "date >> ~/failed-shell-calls.txt" }
        ]
      }
    ]
  }
}
```

The `PreSkillShellCommand` event is filtered in a related way: its matcher selects the tool that runs the command, `Bash` or `PowerShell`.